A translation service deploys on whichever cloud each customer already uses. Its developer wants to test blank-reply handling with models that can decline requests on all of those clouds.

The behavior to test is the classifier refusal, a status 200 response with no answer or a partial one, returned when a safety check declines. Four models have classifier refusals in the Messages API on every listed cloud platform: Claude Opus 5.5, Claude Opus 5, Claude Sonnet 5.5 and Claude Haiku 5.5. That covers Amazon Bedrock, Amazon Bedrock (bedrock-runtime), Claude Platform on AWS, Claude Models on Google Cloud (Anthropic managed and Google managed), and Microsoft Foundry (hosted on Anthropic and hosted on Azure).

With any of the four, the service checks `stop_reason` for `refusal` before reading the content. The `category` and `explanation` fields inside `stop_details` can be `null`, so tests should allow for that.